**Host checklist for the MCP tunnel stack on Docker Compose**

The host checklist for MCP tunnels on Claude Platform (research preview) covers software, network and upstream servers:

- Docker and Docker Compose must be installed. The manual flow, which skips programmatic access, adds `openssl` 1.1.1 or later.
- Outbound connections must reach `api.anthropic.com` on 443 TCP and the tunnel edge on 7844 over both TCP and UDP.
- At least one MCP server must be running and reachable from the host at the address listed under `routes` in the proxy configuration.